Validation sits between creating an encryption key resource and attaching it to a workspace when the Anthropic Terraform provider is configured for the Claude API. The two changes therefore don't belong in one apply. After granting Anthropic access to the key, apply only the key resource, `anthropic_external_key`, and then validate the key. The workspace is edited last, by setting `external_key_id` on its `anthropic_workspace` resource. From that point the workspace keeps the key, because an attached key can't be detached or replaced.